**We run a persistent shell for Claude's bash tool. When a command hangs, is killing the bash process enough?**

Not for a complete implementation. Your application owns the timeout for the Claude API's bash tool, and it has three jobs when a command hangs: kill the shell, kill every process the shell started, and then restart the session. To make the children reachable in Python, launch bash with `start_new_session=True`, which places it in its own process group so that a timeout can kill every child:

```python
import subprocess

process = subprocess.Popen(
    ["/bin/bash"],
    stdin=subprocess.PIPE,
    stdout=subprocess.PIPE,
    stderr=subprocess.STDOUT,
    start_new_session=True,
    text=True,
)
```

The flag only prepares for cleanup. You still have to give each command a deadline and act once it passes. Without one, a command waiting for input blocks the session forever.